A 400 error is the result of trying to force a tool call on Claude Opus 5.6, Opus 5.5, Sonnet 5.6, Sonnet 5.5, Fable 5.2, Fable 5.1, Mythos 5.2 or Mythos 5.1. Changing the thinking configuration doesn't help, and neither does switching between `tool` and `any`, because these eight models reject both `tool_choice` types. One alternative is to keep `tool_choice` at `auto` and ask for the tool in a `user` message, then check for a `tool_use` block. Models outside this list, such as Claude Opus 5, do accept forced tool use.